**To get JSON out of Claude via tool use, I figured the main work is the schema, error handling and testing. Is that the whole recipe?**

Those can be useful, but they are not the key points. A reference answer in the evaluation set of the July 2024 Claude Cookbook guide "Retrieval augmented generation", from the Claude 3 era, says that getting JSON output through tool use relies on three things:

1. Providing a single tool.
2. Setting `tool_choice` explicitly.
3. Writing tool names and descriptions from the model's perspective.

In the guide's recorded run, the Claude 3.5 Sonnet judge failed an answer that focused on schema definition, error handling and testing, because it never mentioned `tool_choice` or the perspective from which tools should be defined.